Someone signing up for Claude may wonder why a phone number is requested and what happens to it afterward. The request exists to help keep spam and abuse off the service. As for the number itself, it serves only to verify the account and is put to no other use. This sign-up step is Claude's phone verification.